The owner of a small online language school wants students to attend lessons without leaving her site, and she wants the lesson to look like the Zoom they already know. Her developer has little time and no plans to design a custom video layout.

Client View, part of the Zoom Meeting SDK for Web, fits this case. It embeds a full-page Zoom meeting in a web application and takes over the page, rendering an interface identical to the Zoom Web Client. The Client View skill in the partner-built Zoom plugin (GitHub repository anthropics/knowledge-work-plugins) lists it as best for "Quick integration, standard Zoom UI" and says it needs minimal customization. Because the meeting occupies the full page, students see the standard Zoom interface while a lesson is running.